To have Claude repeat a task without losing earlier work, two things are needed: the prompt has to come back when the session ends, and the changes already made have to survive. A plugin in the Claude plugin marketplace does both. It catches session exits through a stop hook, supplies the user's prompt again automatically, and keeps every file modification and the git history from one iteration to the next. That plugin is Ralph Loop.